**The Design systems capability in Enterprise custom roles**

Design systems is a capability in custom roles on Claude Enterprise plans, and it determines who can create design systems in Artifacts. An admin finds it under Artifacts in a role's Capabilities tab and switches it on or off for that role. A design system stores colors, fonts, and components that Claude applies to new decks and designs.